# Practice Problems: Rebuilding a Version `0x01` Leaf

Work through these before writing a verifier for the Access Transparency transparency log, which is in beta. A leaf entry is a version byte followed by canonical JSON built from an event served by the Activity Feed.

**Problem 1.** List the top-level keys of version `0x01` in the sorted order that canonical JSON requires.

*Answer.* `accessed_at`, `accessor_department`, `actor`, `created_at`, `id`, `organization_id`, `organization_uuid`, `reason_code`, `resource_details`, `type`, `workspace_id`. All 11 are required, and this version has no optional field.

**Problem 2.** The feed serves `"resource_details": { "type": "message", "id": "msg_01HXAMPLE12345678" }`. Write the leaf value.

*Answer.* The object has exactly the keys `type`, `id` and `parent`, and `parent` is always `null`:

```json
{"id":"msg_01HXAMPLE12345678","parent":null,"type":"message"}
```

**Problem 3.** An access event has no `resource_details`, which is common. Is `{"id":null,"parent":null,"type":null}` correct?

*Answer.* No. The leaf holds `"resource_details":null`. The same applies to an `actor` that is omitted or served as `null`. A present `actor` has only `type` and `email_address`, and `email_address` is always `null`.

**Problem 4.** You re-derive both timestamps, and each has a fractional part of 250 milliseconds. How does each one end?

*Answer.* `created_at` ends in `.250000Z`, because nonzero microseconds take exactly six digits. `accessed_at` ends in `.250Z`, the shortest of zero, three, six or nine digits that preserves its nanoseconds. With a zero fraction, both omit fractional digits. Both are RFC 3339 in UTC.

**Problem 5.** May a verifier change the case of `reason_code` or trim it?

*Answer.* No. Every string value, including `reason_code` and both timestamps, is copied byte for byte as served.